**Voyage AI's three interfaces and what an Atlas key asks of them**

Voyage AI is the third-party provider covered in Claude Platform's embeddings guide; Anthropic offers no embedding model of its own. Its embeddings, which are numerical representations of text, are available through three interfaces:

- the official `voyageai` Python package
- HTTP requests sent to the Atlas Embedding and Reranking API
- an official TypeScript client

Two of these carry a condition when the credential is a model API key from MongoDB Atlas. The Python package has to be at version 0.3.7 or later, and the TypeScript client needs its `environment` option set to `https://ai.mongodb.com/v1`.